**GitHub option unavailable once Cowork and chat are merged**

A Claude user whose account has moved to the combined Cowork and chat experience can't currently use one GitHub option, because the merged experience doesn't support Add from GitHub. On Pro, Max, and Ultra plans, which receive the change in stages, there is no switching back to separate "Chat" and "Cowork" options afterward. Team and Enterprise plans have the merged experience where Chat and Cowork unified is on.